Rosa is a freelance web developer who has inherited a client's repository with two years of commits. While she talks through the code in a chat with Claude, she keeps switching to a terminal to remind herself of how the project's history unfolded. She wants that history in view next to the conversation.

Branchline addresses this. It is a plugin in the Claude marketplace, found at claude.com/marketplace/plugins/branchline, and its listing describes its purpose this way: "See your repository's Git history live beside the chat." Because the history appears alongside the conversation and stays live, Rosa can read the discussion and the state of the repository in the same place. To get it, she opens the Branchline listing and chooses "Add to Claude," a link that opens in a new tab.